Clutch, according to the Clutch.co listing in the Claude marketplace, helps users find, compare, and hire agencies and consultants. The listing names four fields that its providers span: marketing, development, design, and IT services. It adds "and more", so these four are examples of what Clutch covers and not a complete list of its categories.